**Briefing: how the speed-to-lead skill keeps questions to a minimum**

The speed-to-lead skill, part of Anthropic's Small Business plugin, directs Claude to ask few questions of both the business owner and the people sending inquiries. Four of its instructions show the pattern.

Data answers the setup questions where it can. To draft qualification criteria (the description of which jobs the owner wants), Claude examines HubSpot closed-won deals and QuickBooks paying customers for services involved, customer size and type, geography and realistic travel distance, worthwhile deal sizes, and patterns in deals that were lost or refunded.

Missing tools do not trigger a long interview. An owner who has neither a CRM nor an accounting connector is first asked for a rough sense in a couple of lines: what they take on, who it is for, how far they travel, and what is too small. Two lines are enough to sort on. Should the owner prefer not to answer, Claude drafts from the inquiries and confirms once. The skill regards working with zero connectors as fully supported and not a degraded path.

Prospects get one question. An inquiry lacking the information needed to sort it is labeled Unclear, and the reply asks only the question whose answer changes the outcome, most often what service, where, or when. The skill rules out the alternatives: "Not a form, not four questions."

Corrections are kept. Claude writes down why the owner overrode a sort, and an override that occurs twice becomes a change to the stored criteria, which spares the owner from fixing the same sort again and again.